**Built-in `gh api` in Claude Code 2.1.288**

`gh api` became available as a built-in command in Claude Code cloud sessions whose image has no GitHub CLI (the `gh` tool). The addition shipped in Claude Code 2.1.288 on October 2, 2026. For self-hosted runners, that release improved the built-in as well: a refused gh command printed its `gh api` equivalent, and `--paginate` followed every page of a repository's lists.